**Q: Our authorization server rejects `offline_access` as an unknown scope, yet Claude Desktop on 3P keeps requesting it in access-token mode. I never listed it. How do I stop it without losing silent refresh?**

The app adds it because of `appendOfflineAccess`, a boolean in the `inferenceIdpOidc` object of Claude Desktop on third-party (3P), since version 2.7032.0. It defaults to true. When `bearerTokenType` is `access_token`, it appends `offline_access` to your scopes so that the identity provider returns a refresh token for silent refresh.

Your situation is the only one in which you should turn it off. Set `appendOfflineAccess` to false, then add your authorization server's own refresh-token scope to the space-separated `scopes` string.